**Avoiding duplicate tools from a connector and a plugin**

A person can have your connector from Anthropic's directory and also install your Claude plugin, which bundles the same MCP server. That person should see the product's tools once, not twice. To get a single set, copy the URL of the server already listed in the directory into the `url` value of the plugin's `.mcp.json`. For a server listed at `https://mcp.example.com/mcp`, the line is:

```json
"url": "https://mcp.example.com/mcp"
```